**Should I strip redacted_thinking blocks before the next API call?**

*They're encrypted and I can't read them, so I figured they're dead weight. My plan is to filter them out when I send the conversation back to Claude.*

Keep them. A `redacted_thinking` block is what the Claude API returns when safety systems flag Claude's internal reasoning during extended thinking: some or all of the thinking is encrypted, and the encrypted content is placed in the block's `data` field. You can't read it, but it still has a use. When the block is passed back to the API, it is decrypted, and that lets Claude continue its response without losing context. The benefit depends on the block being sent back, so include redacted blocks in what you return to the API.